**Q: An MCP tool gave me a picture in an earlier response from the beta Messages API on the Claude Platform. What shape does that image take when I send it back?**

It goes back as a `BetaMCPToolResultImageBlockParam`, defined as an image from an MCP (Model Context Protocol) tool's result, sent back from an earlier response. This is one of two members of the union `BetaMCPToolResultContentParam`; the other is `BetaTextBlockParam`.

The image param has three fields. `type` is the string `"image"`. `source` is a `BetaBase64ImageSource`, which carries the image's media type and its base64 data. `transformations` is optional and may be null; its type is `BetaImageTransformationsParam`, and it configures the transformations that the server applies to the image before the model observes it.